The Compliance API's Activity Feed is called with an Admin API key, so the broadest OAuth credential on Anthropic's Admin API stops short of it. Apart from that gap, the credential reaches nearly all endpoints of a Claude Console organization, OAuth-only ones included. It is the `org:admin` OAuth token. The default SDK client and the `ant` CLI read it automatically from `ANTHROPIC_AUTH_TOKEN` and send it as `authorization: Bearer`.